The system prompt at a travel booking startup has grown over many releases, and the engineer who owns it suspects that some lines were written for models the team no longer runs. His manager also wants the bill lowered. The team has been migrating its subagents into one agent with the single agent loop kit, from the GitHub repository anthropics/single-agent-loop-kit.

Two Claude Code commands answer these requests, and the kit calls on them rather than rebuilding them. `/claude-api prompt-audit` finds instructions written for older models, and the kit uses it in step 5, the upkeep step (`skill/steps/05-upkeep.md`), which shrinks the prompt, prunes skills and settles ownership. `/claude-api cost-optimize` trims spend, and the kit places it at a particular moment: once the design has settled.